**Exercise: will the session start? Matching `allowed_domains` against `allowed_hosts` in Claude Managed Agents**

*Setup.* An agent in Claude Managed Agents (beta header `managed-agents-2026-04-01`) has `web_fetch` enabled, and its `allowed_domains` list (the only hosts the tool may reach) contains `docs.example.com`. It will run in a cloud environment with `limited` networking, whose `allowed_hosts` list also governs `web_search` and `web_fetch`. Predict each outcome before reading the answer.

**1. `allowed_hosts` is `["example.com"]`.**
Session creation fails with a 400 error. An `allowed_hosts` entry stands for one exact host unless it begins with `*.`, so the tool's entry is not within it.

**2. `allowed_hosts` is `["docs.example.com"]`.**
The entry is within the list, so it causes no error.

**3. `allowed_hosts` is `["*.example.com"]`.**
The entry is within this list as well.

**4. A session from case 2 is updated to add `arxiv.org` to `allowed_domains`.**
The update gets the same 400 error. Either put the host in `allowed_hosts` or leave the entry out of `allowed_domains`.

**5. In case 2, the agent fetches a URL on `api.docs.example.com`.**
The tool's entry covers its subdomains, but the exact-host entry in `allowed_hosts` does not match this host. The call returns a `url_not_allowed` error result.

**6. A `web_search` call finds a page on a host that `allowed_hosts` does not match.**
The result is omitted.

*Other SDKs.* Java and PHP spell these fields `allowedDomains` and `allowedHosts`, alongside `blockedDomains`, `userLocation` and `maxContentTokens`. C# and Go use `AllowedDomains`, `AllowedHosts`, `BlockedDomains`, `UserLocation` and `MaxContentTokens`, and they name the toolset's `configs` array `Configs`.